A quality manager must know which vendors agreed to his company's quality terms. One objected to a single clause, one listed a few assumptions of its own, and one ignored the subject.

The supplier bid record in the claude-for-manufacturing plugin's supplier-bid contract sorts these replies with three required fields. The `quality_clause_acceptance` field takes `accepted_all`, `accepted_with_exceptions` or `not_stated`, and `not_stated` is never read as accepted. The vendor who ignored the subject is recorded that way and has not agreed.

The `clause_exceptions` list holds each clause the supplier excepted, with the supplier's words, and it is empty only under `accepted_all`. The objecting vendor's clause appears there.

The `exceptions` list holds every other exclusion or assumption the supplier listed, verbatim, which is where the second vendor's assumptions go. An empty `exceptions` list means the supplier listed none.